**Why pricing a Claude call takes two rates**

Working out a bill for Claude usage takes two numbers per model, not one, because the tokens going in and the tokens coming out are charged at separate rates. Tokens are the pieces of text that models process, and each rate is expressed as a price for one million of them. These are the input rate and the output rate, and the place to find today's figures is Claude's pricing page.